An engineering manager, Olu, sees in his telemetry that Claude Code sometimes writes a new conversation summary from scratch even though it can prepare one in advance. He would like a breakdown of why before he asks anyone to change how they work.

Claude Code's auto-compaction can prepare a summary in the background before the context window fills, and the OpenTelemetry event `claude_code.compaction` reports what happened in `precompute_reuse`. The value `"hit"` means the prepared summary was reused. Three other values give the reason a fresh summary was computed instead:

- `"miss_custom_instructions"`
- `"miss_hook"`
- `"miss_not_ready"`

Olu groups the events by this attribute and compares the `"hit"` count with each kind of miss. The breakdown covers only manual compactions and automatic idle compactions in interactive terminal sessions, because the attribute is set for those alone.